A freelance developer is writing onboarding notes for a client's new testers. She needs to list, by exact name, the bundled know-how that comes with the plugin that links Claude to the client's test platform, so that the testers recognize those names when they see them.

The plugin is Functionize MCP, from the Claude marketplace on claude.com, and it includes two skills. One is named `functionize` and the other is named `functionize-prompting`. They are packaged alongside the Functionize connector, which connects to `mcp.functionize.com`. The listing describes the plugin's bundled skills as being for driving the hosted Functionize MCP server well, across test authoring, session management, and agent-orchestration workflows. Her notes therefore list one connector and two skills, with both skill names in lowercase.